**Q: So my side project is all TypeScript, and I'd love it to chat with Claude through our AWS account's Bedrock setup. What do I `npm install`, and what does a call look like end to end?**

Install the Bedrock package of the Anthropic SDK:

```bash
npm install @anthropic-ai/bedrock-sdk
```

It exports `AnthropicBedrockMantle`, the client class for Claude in Amazon Bedrock on the `bedrock-mantle` endpoint. The region option is camel-cased as `awsRegion`.

```typescript
import { AnthropicBedrockMantle } from "@anthropic-ai/bedrock-sdk";

const client = new AnthropicBedrockMantle({ awsRegion: "us-east-1" });

const message = await client.messages.create({
  model: "anthropic.claude-opus-5-5",
  max_tokens: 1024,
  messages: [{ role: "user", content: "Suggest a name for a houseplant." }]
});

const textBlock = message.content.find((block) => block.type === "text");
if (textBlock) {
  console.log(textBlock.text);
}
```

The `find` call looks for the first content block of type `"text"`, and the `if` check guards against there being none.